Someone asks a board-game shop's rules assistant how many cards to deal. The Claude API request behind that short question carries the complete rulebook, plus definitions for stock lookup, order tracking and event booking, because the builder function attaches everything every time.

Repeated input of this kind is found by reading the request-building code, and a cost profile asks three things about it. Is documentation or a manual inlined into every request? How many tokens do the tool schemas (the definitions of the tools Claude can call) take? Does every request need every tool? Here the rulebook is always inlined, and a rules question has no use for event booking.

The answers feed input-token hygiene, one of the free wins that lower spend without lowering output quality. Free wins come before tradeoffs such as changing `effort` or the model.